The problem that programmatic tool calling (PTC) targets on the Claude API is the overhead of standard tool use. There, each call is a separate round trip: Claude calls the tool, the result lands in its context, Claude reasons about it, and then it makes the next call. Every trip adds latency and tokens. A sequence of reading a profile, looking up orders and checking inventory costs three of them, and most of the data passed along is never needed again. PTC lets Claude compose such calls into a script.